**Q: I heard Bun always installs missing packages by itself, so my Agent Skill's TypeScript script can never hit a missing dependency. True?**

Not always. Bun auto-installs missing packages at runtime only when no `node_modules` directory is found. If one exists anywhere up the directory tree, auto-install is disabled and Bun falls back to standard Node.js resolution.

Where auto-install applies, the script needs no `package.json` or `node_modules`, and TypeScript works natively. Pin versions directly in the import path of `scripts/extract.ts`:

```typescript
import * as cheerio from "cheerio@1.0.0";
```

Then run it:

```bash
bun run scripts/extract.ts
```

Packages are cached globally. The first run downloads them, and subsequent runs are near-instant.